**Design note: why EFS is switched on per project and never per account**

*Context.* Our company resells Claude through Amazon Bedrock to other businesses, which Anthropic calls end customers. We plan to offer them Enterprise Frontier Safeguards (EFS), under which retained prompts and responses sit in customer-controlled storage. A company in our position offers EFS by becoming an EFS platform, and the arrangement applies only to the models that EFS covers.

*Unit of isolation.* Every end customer who uses EFS gets a Bedrock project of their own inside our AWS account. Each project is linked to a user profile in our Anthropic organization, and the profile tells Anthropic which end customer it is dealing with. If an issue arises with one end customer, Anthropic can isolate it from the others.

*Rejected alternative.* Enabling EFS once for the whole AWS account, or for the AWS Organization, looked simpler. It defeats the isolation above, because EFS belongs only on the projects of eligible end customers and we attest to each customer's eligibility separately. It has a runtime cost too: requests that don't name a linked project can fail with a 400 error.

*Decision.* EFS is on for eligible customers' projects and off for the account. So that our account doesn't inherit EFS or Enterprise Data Controls if our AWS Organization enrolls, we opt out of both programs explicitly:

```bash
aws bedrock put-trusted-access-program-account-enrollment \
  --program-identifier anthropic-efs \
  --opt-in disabled \
  --region us-east-1

aws bedrock put-trusted-access-program-account-enrollment \
  --program-identifier anthropic-edc \
  --opt-in disabled \
  --region us-east-1
```

*Constraint.* These commands could also end zero data retention on an account that has it. The account we dedicate to customer traffic therefore must not have zero data retention, and it must not be one that uses EFS for our own traffic.